# Configuration review: an OIDC provider for Claude Tag with no condition

A teammate submits this workload identity provider so that the Claude Tag agent in one Slack channel can call Google Cloud. An agent is Claude's identity in a channel.

```text
Provider type:       OpenID Connect (OIDC)
Issuer URL:          https://identity.anthropic.com/agents
Attribute mapping:   google.subject = assertion.sub
Attribute condition: (empty)
```

**What is correct.** The provider type, the issuer URL and the mapping of `google.subject` to `assertion.sub` match what a Claude Tag Google Cloud identity connection uses.

**What blocks approval.** The attribute condition, which decides which tokens the pool accepts, is empty. Google allows that, and nothing checks it for you. All Claude Tag organizations share this issuer, so agents of every other organization could authenticate to the pool. Every Claude Tag connection type needs a subject check, and here it is the condition on `assertion.sub`.

**Requested change.** Only one agent needs access, so the strongest form fits:

```text
assertion.sub == "wimse://identity.anthropic.com/org/<your organization ID>/agent/<agent ID>"
```

A second agent would get its own comparison, joined to the first with CEL's or operator. The minimum acceptable alternative is the `assertion.sub.startsWith(...)` form on the organization's subject prefix. It admits all of the organization's agents to the pool, while roles can still go only to individual `principal://` members.

**Where the subject comes from.** Copy it from the channel's **Advanced** tab in Claude's admin settings. If the tab shows none, learn it from Cloud Audit Logs after a first token exchange. Before it goes into the condition, an IAM grant or a VPC Service Controls rule, confirm that it starts with your **Subject prefix**.